**Some data in a `slab/` object is past retention. Shouldn't that object be gone by now?**

Not necessarily. On Claude Platform, Enterprise Frontier Safeguards (EFS, in beta) treats a `slab/` object in your Amazon S3 bucket as a whole: Anthropic deletes it only after everything in that object is past its retention period. One unexpired piece keeps the object in place.

When the time comes, Anthropic deletes through the maintenance role, the same role it uses for objects under `media/`. Since the bucket keeps versions, that delete only adds a delete marker, and the old version stays. The lifecycle rules permanently delete the old version at least 3 days later and then remove the marker.